Required properties that allow `null` are good practice in Claude structured outputs on any model, because they help avoid losing values. Mark every property as required, and permit `null` wherever the input might lack a value. On Claude 5.5 and earlier models, each such nullable property counts toward the limit on union types.

```json
{
  "type": "object",
  "properties": {
    "email": { "type": ["string", "null"] }
  },
  "required": ["email"],
  "additionalProperties": false
}
```